Claude's vision capabilities let it analyze and understand images that a user uploads to a chat, including photos, screenshots, diagrams and handwritten notes. A handwritten family recipe is one practical case. After the user uploads a picture of the recipe, Claude extracts the written text, adds helpful context about the ingredients or cooking techniques involved, and creates a digital recipe card that the family can cook from and share.